**I mostly care about the website side of my Kajabi business: blog, landing pages, navigation, that kind of thing. Which tools does the Kajabi connector give Claude for that?**

Nine tools in the Kajabi connector's Claude marketplace listing relate to site and content work. Blogging has `create_blog` and `create_blog_post`, and landing pages have `create_landing_page`. Navigation is covered by `create_navbar` and `create_navbar_link`. The remaining four are `create_form`, `create_post`, `create_announcement` and `add_media`. Note that `create_post` and `create_blog_post` are listed as separate tools. The listing's description also says that Claude can publish blog posts and landing pages and update a site's theme content.